A mobile developer, Tomás, has just merged a fix for a crash on the checkout screen. His team keeps a spreadsheet of "bugs that review should have caught", and nobody ever looks at it again.

Claude Code's `/eval-builder` command gives that bug a more useful place. It keeps a test set: past pull requests, some that introduced a bug and some healthy, on which `/code-review` is run and scored. After fixing another bug, Tomás opens Claude Code at the repository root and runs:

```text
/eval-builder
```

Claude reuses the saved set, and Tomás has it add the pull request that introduced the crash. The set lives in `.claude/code-review/eval/`, and committing that folder shares it with the team. The command is in public beta and requires a Claude subscription, Claude Code v2.1.346 or later, and a full clone of the repository.